Resuming an agent's run later, without managing a database or save-points, depends on having a record of the run stored apart from the agent's process. Anthropic keeps such a log and appends each model call, tool call, and result to it, which also lets updates stream to the developer in real time. An idle session has its container checkpointed so it can continue from the pause, and history carries over between interactions unless someone deletes the session. This event-based design, used in place of request/response, is how Claude Managed Agents handles sessions.